A sailing-trip planner on Claude Mythos 5.1 chats casually about marinas, then faces a hard question about tides, fuel, and overnight stops. The developer wants deeper work from that point onward without losing the cached conversation.

Per-message effort covers this. It entered beta for Claude Opus 5, Claude Fable 5.1, and Claude Mythos 5.1 on the Claude API on September 1, 2026, and on Google Cloud on September 3, 2026. It changes effort partway through a conversation while preserving the prompt cache.

The request needs the `mid-conversation-output-config-2026-07-01` beta header, which is the same on both platforms. Inside `messages`, at the point where the routing question arrives, the app adds a `role: "system"` message carrying `output_config.effort`. That setting changes effort for later turns, and another such message can change it again when small talk resumes.